Assigned to an unfamiliar legal issue, a student in a criminal defense clinic needs to work through the case for internal use and also doesn't know where to begin reading. Anthropic's legal-clinic plugin, in the anthropics/claude-for-legal repository, has a separate command for each need.

For analyzing a case internally, `/memo` produces a memo in IRAC format, a structure for legal analysis, with the research gaps flagged.

For starting legal research, `/research-start [issue]` produces a roadmap made up of statutes to check, case law areas and search terms. He puts his issue in place of `[issue]`. The plugin's `ramp` onboarding skill attaches a warning to this output: the items are "leads, not authoritative cites". He uses the roadmap to decide where to look, and he verifies every citation himself before it goes into anything.